**`gcp_secret_manager` and `aws_secrets_manager` side by side**

`gcp_secret_manager` and `aws_secrets_manager` are two `secret_store` types for a self-hosted Claude Managed Agents server. Each takes a `prefix` plus one location field. Google Cloud uses `project`, which must be the project ID and not the project number. AWS uses `region`.

```yaml
secret_store:
  type: gcp_secret_manager
  project: my-project        # the project ID, not its number
  prefix: cma-server-prod--
```

```yaml
secret_store:
  type: aws_secrets_manager
  region: us-east-1
  prefix: cma-server/prod/
```

With either type, the server authenticates to the cloud in the same way that it does for inference.